**Turning the session quality survey back on for OpenTelemetry capture**

An enterprise that collects Claude Code's session quality survey responses through OpenTelemetry needs the survey to be active. A way to re-enable it for that purpose arrived with version 2.1.136 on May 8, 2026. The switch that brings the survey back is named `CLAUDE_CODE_ENABLE_FEEDBACK_SURVEY_FOR_OTEL`.